**Decision guide: does a record stay when the join is narrowed to the overlap?**

A user of the data-consolidate skill in the Claude for Manufacturing plugin can narrow a join to the date overlap between systems. The resulting window does not treat every tab alike. The kind of record decides the rule.

**Is it activity?** The tabs are `production_output`, `downtime_events`, `inspection_results`, `plan` and `operation_actuals`. Scope them to the overlap. A row outside it goes in Class 7, the class given to out-of-window rows.

**Is it an open commitment?** These are open `sales_orders` lines and open `production_work_orders`. Keep them by status, whatever their dates; an open order is in scope until it closes. A sales order line with a promised date and no order date is never out of window for lacking one.

**Is it a closed commitment?** A shipped sales order or a closed production work order counts as activity and is scoped by its own ship or close date.

**Is it reference history?** The tabs are `purchase_orders` and their receipts, `maintenance_work_orders`, `ncrs` (nonconformance reports) and `lots`. Keep them for a lookback period before the window start. Use the Plant context's lookback if one is set; otherwise use 180 days and state that it is a default, not plant-set. Label these rows as history and leave them out of the window's totals. Never put a record in Class 7 because narrowing removed the history that explains it.

The two kinds of work order land under different rules. Maintenance systems call repair tickets "work orders" too, but those are different records with different numbering, and joining them to production work orders produces nonsense. Output and column names always say "production work order" or "maintenance work order," never "work order" or "WO" alone.